A home-renovation planner on Claude Opus 5.5 talks homeowners through kitchens and bathrooms over dozens of turns. When the homeowner moves the project to a cheaper finish tier, the backend rewrites one sentence of the top-level `system` field, and that request processes the whole chat uncached.

The cause is position. Prompt caching in the Claude API is a prefix match over a prompt rendered as `tools`, then `system`, then `messages`, and a change invalidates everything after it. Top-level `system` comes ahead of the entire history, so editing it discards every cached turn. A mid-conversation system message, an entry with `role: "system"` appended to `messages[]`, lands after the history, so the cached prefix survives.

```json
{"role": "system", "content": "The homeowner chose the budget finish tier. Suggest materials from that tier."}
```

The planner appends this after the latest user message. Claude Opus 5.5 accepts it without a beta header, on platforms that support the feature.